`get-weather-forecast` is a demo tool added to the Model Context Protocol (MCP) `everything` server for SEP-2106, a proposal created on 2026-01-06 and now Final. It returns a raw array of hourly forecasts, matching the proposal's motivating example. Its `outputSchema`, the schema for the result, has an array type at the root:

```typescript
z.array(HourlyForecastSchema)
```

Its `structuredContent`, the result itself, is the direct array `[{hour, temp, conditions}, ...]` with no container object. SEP-2106 requires servers that return arrays this way to emit a `TextContent` block with the serialized JSON too, for older clients.